**`org/<name>` references to shared classifiers in Claude Approvals**

`org/<name>` lets a repository's Claude Approvals policy file use a custom classifier stored in the organization's config repository. A classifier is something a policy condition can read, and a custom one is a classifier you define yourself. Save it in the config repository's `.claude/classifiers/<name>/` folder and merge it there first, then write `org/<name>` in another repository's `.claude/approvals.yml`. Deleting the classifier while references remain causes Approvals to refuse those policy files, so remove the references beforehand.